An investigative journalist's helper script forgets everything between questions, so her developer glues the previous answer onto each new prompt by hand. The script uses `query()` from the Claude Agent SDK for Python, which creates independent, stateless sessions.

`ClaudeSDKClient` is the stateful alternative: it maintains conversation state across multiple queries. Choose it over `query()` for multi-turn investigations that build on previous findings, iterative refinement of research, and complex analysis requiring sustained context.

```python
async with ClaudeSDKClient(
    options=ClaudeAgentOptions(model="claude-opus-5-5", allowed_tools=["WebSearch", "Read"])
) as research_agent:
    await research_agent.query("What is Anthropic?")
    async for msg in research_agent.receive_response():
        print(msg)
    await research_agent.query("What are some of their products?")
    async for msg in research_agent.receive_response():
        print(msg)
```

Both questions go through the same `async with` block, so the second inherits the first one's context and the manual gluing can go. Unrelated one-off questions still belong with `query()`.